**Does a project's plugin list replace your user list?**

It doesn't. Say `~/.claude/settings.json` turns on one Claude Code plugin and the project's higher-precedence `.claude/settings.json` lists only a different one. Your user value still decides the first plugin, provided no higher source names it, because silence about an id changes nothing. When several files do name the same id, the top-ranked one wins. This is the key-by-key merge that Claude Code applies to `enabledPlugins` entries.